**We reach Claude through a cloud provider, and we switch models a lot. Is streaming limited to certain models or to Anthropic's own API?**

Message streaming works on every Claude model through the Messages API. It is available on these platforms:

- Claude API
- Amazon Bedrock
- Amazon Bedrock (`bedrock-runtime`)
- Claude Platform on AWS
- Claude Models on Google Cloud (Anthropic managed)
- Claude Models on Google Cloud (Google managed)
- Microsoft Foundry

Streaming has stable status on all of them. The one caveat concerns format: Amazon Bedrock's `bedrock-runtime` endpoint does not stream plain server-sent events.